# How to install the security-guidance plugin from the Claude Code terminal

The security-guidance plugin has Claude look for flaws such as injection, unsafe deserialization and unsafe DOM APIs in the code it changes, then fix them in that same session, ahead of the pull request. These steps set it up for one developer's machine.

**1. Check Python.** Version 3.7 or later must be on your `PATH`. Two situations raise the requirement to 3.10 or later. One is the agentic commit review, the deeper review that reads surrounding code when Claude commits or pushes. The other is any model-backed review when Claude Code runs through a third-party provider such as Amazon Bedrock or Google Cloud's Agent Platform.

**2. Check `pip` and connectivity.** The first time the plugin runs, it builds a virtual environment under `~/.claude/security/` and installs the Claude Agent SDK there. That step needs both `pip` and network access.

**3. Start Claude Code.** Run `claude` in your terminal.

**4. Install from the official Anthropic marketplace.** Paste this at the Claude Code prompt:

```text
/plugin install security-guidance@claude-plugins-official
```

**5. Choose the scope.** A panel opens. Pick **Install for you (user scope)**, which loads the plugin in each new local session you start on this machine.

**6. Wait for confirmation.** The message `Plugin is now active.` marks a finished install. If an error appears instead, search for its wording in the Troubleshoot plugins page of the Claude Code documentation.

From this point the plugin runs automatically as Claude works, and less of the security checking is left for the people who review your pull requests.